A developer building a virtual book club app tries to prepare the audio and video controls early, before the member enters the room. His `stream` variable turns out empty, and nothing told him why.

The `build-zoom-video-sdk-app` skill in the Zoom plugin (Anthropic's knowledge-work-plugins repository) names this as a common mistake with the Zoom Video SDK. `client.getMediaStream()`, which returns the object that controls audio and video, works only after `client.join()`. Called before joining, it silently returns undefined.

```javascript
// Wrong
await client.init('en-US', 'Global');
const stream = client.getMediaStream();  // Returns undefined!
await client.join(topic, signature, userName, password);
```

```javascript
// Correct
await client.init('en-US', 'Global');
await client.join(topic, signature, userName, password);
const stream = client.getMediaStream();  // Works!
```

Moving that one call below the awaited `join()` gives him a working stream.